# Choosing an organization analytics method in the Anthropic TypeScript SDK

`client.organization.analytics` in the Anthropic TypeScript SDK is divided into seven sub-resources: `summaries`, `users`, `apps.chat.projects`, `connectors`, `plugins`, `skills` and `artifacts`. The choice among them depends on the subject of the data, because the call has the same shape everywhere. Every sub-resource offers a single method, `list({ ...params })`, which sends a GET request under /v1/organizations/analytics/ and returns a page cursor type (a type whose name ends in `PageCursor`).

| Subject | Call on `client.organization.analytics` | GET path | Return type |
|---|---|---|---|
| Activity summaries | `summaries.list` | /v1/organizations/analytics/summaries | `AnalyticsSingleDayActivitySummariesPageCursor` |
| Users | `users.list` | /v1/organizations/analytics/users | `AnalyticsUserActivitiesPageCursor` |
| Chat app projects | `apps.chat.projects.list` | /v1/organizations/analytics/apps/chat/projects | `AnalyticsProjectActivitiesPageCursor` |
| Connectors | `connectors.list` | /v1/organizations/analytics/connectors | `AnalyticsConnectorActivitiesPageCursor` |
| Plugins | `plugins.list` | /v1/organizations/analytics/plugins | `AnalyticsPluginActivitiesPageCursor` |
| Skills | `skills.list` | /v1/organizations/analytics/skills | `AnalyticsSkillActivitiesPageCursor` |
| Artifacts | `artifacts.list` | /v1/organizations/analytics/artifacts | `AnalyticsArtifactActivitiesPageCursor` |

Two rows depart from the pattern of the others. Projects are nested under `apps` and `chat`, so the full call is `client.organization.analytics.apps.chat.projects.list({ ...params })`, whereas the other six sit directly below `analytics`. The summaries type is also named differently: it contains `SingleDayActivitySummaries`, while the remaining six types end in `ActivitiesPageCursor`.

Someone who wants activity for users should call `users.list`, and someone who wants activity summaries should call `summaries.list`. A question about a particular kind of object, such as connectors or skills, goes to the sub-resource with that name.